**Form Completion Assistant with Co-Browsing**

Form Completion Assistant with Co-Browsing is a use-case guide in the partner-built Zoom plugin, which lives in Anthropic's knowledge-work-plugins repository on GitHub. The file is `partner-built/zoom-plugin/skills/general/use-cases/form-completion-assistant.md`. It shows how to guide customers through complex forms in real time, using visual assistance together with privacy-protected co-browsing, in which a support agent joins the customer's page while sensitive fields stay hidden from that agent.